# Worked Example: Setting Theme and Fonts in One Visit

Dana uses the Claude app and wants three changes: dark mode, the Atkinson Hyperlegible Next font for the interface, and Claude's responses in that same font.

**Reaching the settings.** After logging in, Dana clicks her name in the lower left corner (initials may appear there instead) and navigates to Settings > Appearance. Had her app shown the older Settings layout, she would have opened Settings > General.

**Dark mode.** Next to Theme she sees System, Light, and Dark. She selects Dark.

**The interface font.** On the same Settings page she finds Interface font, the setting that changes the font of the app's interface. Its list contains Default, Anthropic Sans, System, OpenDyslexic, and Atkinson Hyperlegible Next, and she picks the last one. The word System appears in both this list and the Theme list, but these are two different settings.

**The response font.** Whether Claude's responses share the interface's font is governed by a separate setting, Response font, which offers Match interface and Anthropic Serif. Dana wants the responses in Atkinson Hyperlegible Next, so she chooses Match interface.

| Setting | Dana's choice |
|---|---|
| Theme | Dark |
| Interface font | Atkinson Hyperlegible Next |
| Response font | Match interface |

**A variation.** Suppose Dana later wants Claude's responses in Anthropic Serif while keeping her interface font. She leaves Interface font alone and switches Response font to Anthropic Serif.